**Q: My Java project already depends on anthropic-java. To use Claude in Microsoft Foundry, do I swap that out for a Foundry artifact?**

Keep it and add a second dependency. A Java build for Foundry declares both `anthropic-java` and `anthropic-java-foundry`, in group `com.anthropic`, at version 3.27.0. With Gradle:

```kotlin
implementation("com.anthropic:anthropic-java:3.27.0")
implementation("com.anthropic:anthropic-java-foundry:3.27.0")
```

With Maven:

```xml
<dependency>
    <groupId>com.anthropic</groupId>
    <artifactId>anthropic-java</artifactId>
    <version>3.27.0</version>
</dependency>
<dependency>
    <groupId>com.anthropic</groupId>
    <artifactId>anthropic-java-foundry</artifactId>
    <version>3.27.0</version>
</dependency>
```

Authenticating with Microsoft Entra ID takes a third dependency, the Azure Identity library `com.azure:azure-identity`. Use the latest version listed on Maven Central for that one.